**I've been starting a new chat for every document because I assumed Claude does one file at a time. For month end I need a model, a memo and a deck. Three chats?**

One chat is enough. With code execution and file creation turned on, Claude can handle multiple files in a single conversation, which lets you put together comprehensive reports and analyses that span several files.

For your month-end case, upload the CSV, then ask Claude to create the financial model, write a memo summarizing it, and generate a PowerPoint to share the results, all in the same conversation. Each file you upload or download can be up to 30MB, and creating files consumes more of your plan's usage limit than normal chatting does.